**Porting our Claude Sonnet 5.5 client to Ruby, with a C# version coming later. Is the `display` field called the same thing in those SDKs?**

The spelling differs. In the Ruby SDK, the `display` field of the `thinking` setting is `display_`, with a trailing underscore. In the C# and Go SDKs it is `Display`, and those two SDKs also write `thinking` as `Thinking` and `tools` as `Tools`.

With adaptive thinking, set the field to `"updates"` and send the `thinking-display-updates-2026-08-18` beta in the `anthropic-beta` header. You then receive summaries of the notes that Claude Sonnet 5.5 writes between tool calls. Leave the field out, under any spelling, when the thinking type is `between_tools`: any `thinking` field besides `type` returns a 400 error there.